**Groups on Claude Enterprise: hidden from non-admins unless someone changes a setting?**

Correct. By default, only admins can see groups on Claude Enterprise. To open one up, an admin goes to Organization settings > Groups, opens that group, and makes three choices about it: who can discover it, who can share with it, and who can see its members. Because the admin opens a specific group to make these choices, they are set group by group. Anthropic described this default in its August 13, 2026 changelog entry on sharing skills with groups, a beta feature that depends on an admin allowing sharing with the target group.